Thousands of lectures and course materials were being processed and analyzed every day on one Claude-powered education platform, according to Anthropic's case study. From inputs such as lectures and textbooks, the platform produces summaries, study guides, notes and practice tests personalized from the course content. These content-processing features belong to StudyFetch, the North American company that also offers the Spark.E AI tutor.